A community theater's box-office bot is built on the Claude Agent SDK, and its volunteer developer writes tonight's remaining seat count into the system prompt before each turn. She has heard that products where Anthropic's tooling holds the chat history are safe from "stale reasoning" errors and asks whether hers is.

Those errors come from the preserved-thinking check on models such as Claude Fable 5.2, where a replayed `thinking` block must match the `system` prompt, `tools` and earlier messages that produced it. When Claude Code, claude.ai or Claude Managed Agents manages the conversation history, there is nothing to migrate. The Claude Agent SDK qualifies on one condition: the system prompt given to it stays the same. The changing seat count breaks that condition, so this bot is in scope for a preserved-thinking migration.